**My understanding is that a summary going only to our own HR team doesn't set off the attorney-review check in the employment-legal investigation skill. Correct?**

Correct. In Anthropic's claude-for-legal employment-legal plugin, the internal-investigation skill's gate asks non-lawyers to confirm attorney review before content for an external response, such as an agency charge reply, is drafted. Internal memos, HR summaries and leadership briefings do not trip that gate when they are used only within the organization.

One caution carries over to those internal documents, though. The skill's privilege notice still applies: marking a document does not itself create privilege. According to the skill, whether an output is privileged depends on whether the investigation is attorney-directed, the purpose for which documents are created, and how they are later used or disclosed.